**Q: Can I stash custom tags, like subscription tier or signup channel, on a Claude API user profile? Any limits?**

You can, through the optional `metadata` parameter of `POST /v1/user_profiles`, which attaches free-form key-value data to the profile. It holds at most 16 keys. Each key can be up to 64 characters and each value up to 512 characters. Values must be non-empty strings, so write numbers as strings, and drop a key rather than sending an empty value.

```json
{
  "metadata": {
    "tier": "team",
    "signup_channel": "referral",
    "seats": "12"
  }
}
```

The key names here are examples; you choose your own.